An error in place of a token count often traces back to the request's tool list on the Claude API. Server tools such as web fetch and tool search cannot be counted in advance. What can be counted is narrower: client tools, plus one server tool whose count includes just the first sampling call made by the executor. That exception is the advisor tool, and these rules belong to the token counting endpoint, `messages/count_tokens`.